**Context editing and saved tool results**

Context editing brings a verification step into a Claude Opus 5.6 migration: confirm that your agent saves tool results. For Messages API agents, the step applies when you start from Claude Opus 5.5, Claude Opus 5, Claude Opus 4.8, Claude Opus 4.7, Claude Opus 4.6, Claude Opus 4.5 or Claude Opus 4.1, and also from Claude Sonnet 5.5 or Claude Sonnet 5. Claude Sonnet 5.6 is the one starting model without it. An agent that doesn't use context editing isn't the target of this check.